**Reference card: reading the user profile response, status by status**

In Claude Platform OAuth linked billing (a Beta Service whose endpoints and parameters can change), `GET /v1/user_profiles/{id}` reports how a customer's user profile relates to an app. A connection is the record tying the customer's Claude organization to that profile. Start with `connection_status.type`, then read the fields that apply to that value.

**`connected`**
- Meaning: a connection to the app is active.
- Claude Console label: **Linked**.
- Caution: the status doesn't guarantee that a request bills the customer. Code that sends customer-billed requests must still deal with the `403` codes and both `402` billing errors each time.

**`disconnected`**
- Meaning: the profile was linked earlier, and its connections have ended.
- Console label: **Unlinked**.
- `last_revoked_at` gives the time at which the last connection ended.
- `last_revoked_reason.type` gives the cause. `revoked_by_admin` points to the customer's side: a member of their organization holding the Admin or Billing role unlinked the app. `revoked_by_app_owner` points to the app's side: the owner's organization or its back end did the unlinking.
- Caution: those two reasons are examples, so a parser needs a branch for values that it doesn't recognize.

**`not_connected`**
- Meaning: the profile has never been linked to the app.
- Console label: **Not linked**.

**All three statuses**
- `oauth_connections.data` lists the profile's connections to the app, with a ceiling of 100.
- `truncated` is set when that list might be incomplete. In that case, a connection's absence from the list doesn't show that it doesn't exist.

**Cross-checking in the Console.** The three labels, and the **Unlink** action, show only for members with the Admin role. A colleague without that role can't confirm a status by looking at the User profiles page.